To run the commerce-agents shopping agent while letting the Claude Agent SDK take care of the loop, caching and skill loading, a developer needs a layer that brings the agent's own definition along. That definition is the same static prompt, skills, tool contracts and executor used by `runtime-messages-api`, the repository's Messages API runtime. The layer that supplies them, together with a console, is the package `shopping_agent_sdk`, found under `shopping-agent/runtime-agent-sdk` in the `anthropics/commerce-agents` repository on GitHub.